**Q: Claude just generated a design-elevation skill for me. Do I install only SKILL.md, and do I still restate my design rules in each request?**

Add the entire design-elevation folder to your skills directory, not SKILL.md alone. In this Claude Academy example, the folder contains the main instruction file and five reference files covering design questions, techniques, exemplars, a refinement process and design philosophy. The next time you request a visual output, such as a sales dashboard or a presentation deck, Claude consults these files automatically. You get the elevated result without specifying design requirements each time. Make sure code execution and file creation is turned on in Settings > Capabilities > Skills so that Claude can use the Skill.